Typing `*` in the hope of matching many paths won't work on a Claude Tag authorization server connection, since the asterisk matches nothing but an actual `*` character. Paths also have to avoid backslashes, spaces, letters outside English, the sequences `..` and `//`, any part that ends in a dot, and the characters `%`, `?`, `#`, `;`, `@`, and `+`, a list that may change. These restrictions apply to entries in **Allowed API paths** in federated agent access.